A help desk product shares one system prompt between two Claude models. The developer tuned it against the first model only, got a solid gain, and plans to roll it out to both.

One step remains before that recommendation. In an eval hill-climb, the `/claude-api hillclimb` loop of running a fixed eval, changing something and rerunning, an artifact that will serve more than one model gets a second-model check. The winning version is re-run once on the other model or models, and the final report gives per-model numbers. The reason is that failures are model-dependent, so a win measured on one model doesn't transfer by default. Here the artifact is the shared prompt: the developer runs the eval once on the second model with the winning prompt and reports both models' scores before recommending it.